`Read`, `Grep` and `Glob` are built-in tools of Claude Code, and they supply the file access for the find loop in the Claude Cookbook vulnerability detection agent (April 2026). The find loop is the agentic stage of the pipeline that hunts for memory-safety bugs in C source. Because it is built with the Python Claude Agent SDK, it can drive these three built-in tools to read the code, and the developer writes no hand-rolled file access. Authorization to assess the code is required before the loop is aimed at any real target.